**Changing the tool set of a self-hosted worker**

To remove a default tool such as `grep`, or to add one of your own, write a function that takes an `AgentToolContext` and returns a tool list. The defaults come from `beta_agent_toolset_20260401(env)` in `anthropic.lib.tools.agent_toolset`. A custom tool such as `fetch_url` is decorated with `@beta_async_tool` from `anthropic.lib.tools`.

```python
def tools(env: AgentToolContext):
    return [t for t in beta_agent_toolset_20260401(env) if t.name != "grep"] + [fetch_url]
```

The Anthropic Python SDK invokes this factory one time for each claimed session. It is passed as `tools=tools` to `client.beta.environments.work.worker(...)`, whose tool type matches that of `client.beta.messages.tool_runner`.